# Questions and answers: agents, sandboxes and licensing in the `ant` CLI

`ant` is the official CLI for the Claude Platform, and its code lives in the `anthropics/anthropic-cli` repository.

**Do I need separate `ant apply` files for Amazon Bedrock?**
No. With Bedrock selected through `ANTHROPIC_BEDROCK_REGION` or `--bedrock-region`, `ant apply` manages agents and memory stores from the same files as elsewhere. It sends its requests wherever the Bedrock-only `beta:bedrock:*` commands go.

**Why did `ant apply` stop partway on Bedrock?**
One cause is a resource that Bedrock lacks. The command stops at a skill, an environment, a vault or a deployment, since Bedrock doesn't have these.

**Can I run `ant beta:worker` against Bedrock?**
No, Bedrock is not supported for `ant beta:worker`. The command is likewise unsupported on Google Cloud, Claude Platform on AWS and Microsoft Foundry.

**Where is the code for Claude Managed Agents self-hosted sandboxes?**
Look in the repository's `sandboxes/` directory, which holds the pieces for running them. It is a Go module of its own, separate from the CLI's, and it comes with its own README.

**Is the CLI under the Apache License or the MIT License?**
The project's license is the Apache License, Version 2.0. MIT still covers the older material: any version released before the move away from MIT stays under the MIT License, as does any third-party contribution merged before that move.